The content-strategy skill in Anthropic's Small Business plugin names three sales exports that an owner without connectors can upload, each set to the last 90 days:

- QuickBooks: Reports, then the "Sales by Product/Service Detail" report, exported to Excel or CSV.
- PayPal: Activity, then Download, "Completed transactions" as CSV.
- Square: Reports, then Item Sales, exported as CSV.

Any one of them carries product name, date, revenue and usually quantity.